**Category tags of the Kahoot! plugin**

Kahoot!, a plugin in the Claude marketplace with the tagline "Create kahoots instantly", carries ten category tags on its listing. In the order shown, they are Quiz Maker, Interactive Quiz, Formative Assessment, Employee Training, Engagement, Education, Study Tools, Trivia, Team Meeting, and Test Prep. The list opens with the two tags that contain the word "Quiz".